While a user approves a browserless device on Zoom, the app learns the outcome by asking repeatedly. Every 5 seconds, the `interval` given in the device code response, it sends its device code with Basic client credentials:

```bash
POST https://zoom.us/oauth/token?grant_type=urn:ietf:params:oauth:grant-type:device_code&device_code={DEVICE_CODE}

Headers:
Authorization: Basic {Base64(ClientID:ClientSecret)}
```

Once the user has authorized, Zoom returns both an access token and a refresh token. This is the polling step of the device flow documented in the Zoom plugin's zoom-oauth skill in anthropics/knowledge-work-plugins.